# Decision guide: controlling extended thinking in Claude Desktop's Code tab

Extended thinking is on by default in the Code tab of Claude Desktop. It helps with complex reasoning tasks and consumes additional tokens. The right control depends on your goal and your model.

**You want thinking off.** Set `MAX_THINKING_TOKENS` to `0` in one of two places: a saved local environment, which is a reusable entry in the environment selector, or the local environment editor, which opens from the gear icon on your computer's entry.

```
MAX_THINKING_TOKENS=0
```

On the Anthropic API, this turns thinking off for the models that allow it.

**You want thinking off on Opus 5.** The variable alone isn't enough. Choose effort `high` or lower before the session starts; in the current layout, the levels are under **Effort** in the model picker. A session that began at a higher level must be replaced by a new one at `high` or lower.

**You want a fixed thinking budget.** On a model with adaptive reasoning, the depth of thinking is controlled by adaptive reasoning, so Claude Code disregards the number in a positive `MAX_THINKING_TOKENS` value. Only some models let you opt out:

| Model | Fixed budget available? |
| :- | :- |
| Opus 4.6 | Yes, with `CLAUDE_CODE_DISABLE_ADAPTIVE_THINKING` set to `1` |
| Sonnet 4.6 | Yes, with the same variable set to `1` |
| Opus 4.7 and later | No, always adaptive |
| Sonnet 5 and later | No, always adaptive |
| Haiku 5.5 | No, always adaptive |
| Fable models | No, always adaptive |